**Leaving an untrusted folder's configuration unused in VS Code**

A folder opened in VS Code can carry its own Claude Code settings and MCP (Model Context Protocol) servers. If you have not trusted that folder, the extension asks ahead of your first session there, and answering no means neither the settings nor the servers are used. That question is the Claude Code trust prompt, which the VS Code extension gained in release 2.1.323 (November 12, 2026).